"What word do I actually get back?" asks a developer writing unit tests for a genealogy app that transcribes old letters through the Claude API Python SDK. She has been guessing values like "RateLimitError" and "busy" for her fixtures. The `.type` property on an `APIStatusError`, the SDK exception for a non-2xx response, holds the API's own error type name, not the Python class name. Examples include:

- `"invalid_request_error"`, sent with a 400 for a bad request format or parameters
- `"authentication_error"`, sent with a 401 for an invalid or missing API key
- `"rate_limit_error"`, sent with a 429
- `"overloaded_error"`, sent with a 529 when the API is temporarily overloaded

These four are examples, not the full set; `"billing_error"` is another. Her tests can compare `e.type` against these exact lowercase strings.